A technical writer keeps an internal guide to her company's developer tools. A colleague on an old laptop reports that a capability everyone else mentions seems to be missing from his terminal coding assistant, and she needs to record the minimum version for it.

The capability is Claude Skills, and the tool is Claude Code, Anthropic's agentic coding tool. Support for Claude Skills was added in Claude Code 2.0.20, whose changelog entry is a single line: "Added support for Claude Skills". Her guide can name 2.0.20 as the first release with that support, so a copy at 2.0.19 or earlier predates it and the colleague should update.

A related addition came later. Claude Code 2.0.43 added a skills frontmatter field for declaring which skills to auto-load for subagents.